A finance manager at a DeFi protocol sees some transactions labelled by the system, such as staking rewards, and others carrying custom labels. He expects to build rules from two separate lists. The tres-erp-rule-suggestions skill in the TRES Finance plugin says one list is correct.

According to the skill, classification activities (system-assigned values such as INTERNAL TRANSFER and STAKING REWARDS) and custom activity labels are interchangeable in the Tres Finance rule engine. It therefore tells Claude to always merge both sources into a single "TAGS" list and never to present them as separate categories. The classification activities are fetched by grouping `subTransaction` results with `groupBy: ["tx.classification.activity"]`, then combined with the custom labels.

Tag-based rules must draw their `tags` from that tags section, and if no tags exist, the skill says not to create tag-based rules.